`/cost-per-lead` is a command in the Windsor.ai for CRM & Pipeline plugin for Claude. For each ad campaign it gives three figures: cost per lead, cost per opportunity and cost per won deal. Campaigns are matched to CRM contacts by UTM campaign, the campaign tag carried in a tracked link.

```
/cost-per-lead
```